**I like Auto mode in Claude Desktop, but there's one tool in our company's connector that I want to approve personally every single time. Do I have to give up Auto mode for that?**

No. Claude Desktop v20.12914.0 (2026-12-31) added an "Always ask" option for the tools of an organization's connectors in third-party (3P) deployments. It appears where Auto mode, one of Claude's permission modes, is available. When a connector tool has "Always ask", Claude asks before every use of that tool, and it does so in Auto mode as well. You can stay in Auto mode for the rest of your work and still get a prompt each time Claude reaches for that tool.